**Producing documents while objecting**

Objecting to a subpoena often does not end the need to hand over some material, so production has to be planned as well. Counsel must settle what would likely be produced after objections, whose files and which systems to search, and over what dates. Someone has to review for privilege, whether the in-house team, outside counsel or contract reviewers. Format (TIFF with load file, native or PDF) follows the subpoena or a negotiated protocol, and the privilege log needs a format and fields. Anthropic's `subpoena-triage` skill, in the claude-for-legal litigation-legal plugin, calls this the compliance plan.